Writing a runbook for her help desk, Ingrid wants a list of the named failures staff might see when they remove a group's Claude Code configuration at their Claude Enterprise organization.

The Delete RBAC Group Claude Code Managed Settings endpoint, in the beta Claude Code Managed Settings API, has four specific error codes, each reported in `error.details.error_code`:

- `cmek_key_disabled`, with HTTP status 400
- `settings_history_limit_exceeded`, with HTTP status 400
- `sandbox_egress_restricted`, with HTTP status 403
- `rbac_group_managed_settings_not_found`, with HTTP status 404, meaning the RBAC Group has no Claude Code managed settings

Ingrid should also note that the endpoint can return the general HTTP errors, and that a request without the `anthropic-beta: ce-claude-code-managed-settings-2026-10-06` header, or from an organization not enabled for the beta, gets `404`.